# Gamma in the Claude Marketplace: A Briefing

**What it is.** Gamma is a plugin listed in the Claude marketplace on claude.com, at claude.com/marketplace/plugins/gamma. Its tagline reads "Create presentations, docs, socials, and sites with AI." In full, those four kinds of output are presentations, documents, social media posts and websites, and the listing says a user can turn ideas into any of them directly from Claude.

**What goes in.** The listing names two starting points, prompts and notes. A user can describe what they want in a prompt, or hand over notes they have already written, and Gamma generates designed content from that material.

**How the design is handled.** Three design features appear in the description: smart layouts, customizable themes and AI visuals.

**What the user controls.** According to the listing, Gamma works in 60+ languages, and the user can set both the tone of the content and its level of detail.

**What comes out.** Two export formats are named, PDF and PPTX. The listing presents the language support, the tone and detail controls and the export step as things a user does without leaving their workflow in Claude.

These capabilities are the claims made in Gamma's marketplace listing, which also carries an "Add to Claude" link.